**I've built plenty of p5.js sketches and I'm reading through the algorithmic-art skill. Which parts of its viewer template is Claude allowed to change?**

Only the variable parts may change. Anthropic's algorithmic-art skill splits `templates/viewer.html`, the HTML file that Claude starts the viewer from, into fixed and variable sections.

The fixed sections are kept exactly as shown:
- the header
- the sidebar structure
- Anthropic colors and fonts
- the seed controls
- the action buttons

The variable sections, which are marked in the file's comments, are the ones Claude replaces:
- the algorithm
- the parameters
- the UI controls for parameters

In practice, the skill in anthropics/skills tells Claude to copy the template's exact HTML structure and swap in only the p5.js algorithm and its parameter controls.